Chen is designing a database table for an engineering consultancy on Claude Enterprise. It has to store who each company Plugin is for and when that was decided or changed.

The Plugins API's List Plugin Installation Settings endpoint supplies the columns. Each item in its `data` array is a `PluginInstallationSetting`:

```json
{
  "created_at": "2026-03-14T09:26:53.589793Z",
  "installation_preference": "auto_install",
  "plugin_id": "plugin_01JyHfbRkZvD1gW7oTqXc3Ne",
  "target": {
    "type": "organization"
  },
  "type": "plugin_installation_setting",
  "updated_at": "2026-03-14T09:26:53.589793Z"
}
```

The `type` is always `plugin_installation_setting`, and `plugin_id` is the Plugin's ID. The `target` says whose setting this is, and `installation_preference` is the setting that target holds. The two timestamps differ in meaning: `created_at` is when the target was first given a setting for this Plugin, while `updated_at` is when its setting last changed. Chen uses `updated_at` for his "last changed" column.